**The second batch in Claude Platform's refusal workflow**

The second batch, in Claude Platform's approach to refused batch requests, is the retry step. A refused request is one that the model declined to answer. To build the second batch, a developer goes through the results of the original batch and picks out the requests that were refused. Those requests are then submitted together as a new batch, and that new batch is sent to another model. The example that demonstrates this is titled "Retrying refused batch requests."